**Dimensions that are `null` on Claude Platform on AWS**

`user_profile_id`, `claude_tag_category`, and `claude_tag_user_id` are dimensions (fields that break down usage or cost) of the Usage and Cost Analytics API, which is in beta. On Claude Platform on AWS, all three are `null` on every row. The same is true of the four Claude Managed Agents dimensions: `agent_id`, `environment_id`, `deployment_id`, and `session_id`. The usage endpoint and the cost endpoint are both available on that platform, but these seven fields carry no values in their results.